**Q: I've just added Windsor.ai for Local Business to Claude and I'm new to all this. Is there something that walks me through hooking up my accounts?**

There is a skill for that, called `local-business-get-started`. It handles setup for the Windsor.ai for Local Business plugin and aims to get you to a first answer. The steps it covers are signing in to the Windsor.ai MCP server, connecting your Google Business Profile locations, and connecting the business's social accounts, such as Instagram, TikTok and its Facebook Page. It is the setup skill among the six that the plugin includes; the others deal with individual platforms or with reporting.